An engineering manager whose team builds an SDK for the Model Context Protocol (MCP) is booking staff time for a March specification release. She has been guessing deadlines by counting backward on a calendar.

Under SEP-3398, the MCP release cycle proposal accepted 2026-10-14, the planning phase gives her real dates. Planning begins 8 months before release and lasts until the Core Maintainer review window opens at 6 months before release, a span of two months. At the start of planning, the release managers, who coordinate the cycle, publish the exact milestone dates and cutoff times.

For a March release, planning starts around late July and review opens around late September. The month offsets are only planning targets, so she should schedule her team against the published release calendar, which defines the exact dates and deadlines.